A developer running a recipe chatbot on Claude Sonnet 5.5 noticed that some users saw a blank bubble instead of an answer. Her error handler never fired, because the HTTP status was 200. She patched it by treating any empty reply as "Claude said no", which missed the cases where some text came back first.

On the Claude Messages API, a refusal is a successful response: status 200, with `stop_reason: "refusal"`. The `stop_reason` field is the signal to test. The `content` field is unreliable for this job because it can be empty or partly filled. The `category` and `explanation` fields inside `stop_details`, the object that describes the refusal, are unreliable too, since both can be `null` on a real refusal.

Her handler now reads `stop_reason` on every 200 response and takes the refusal path when the value is `"refusal"`.